**I get the right answers but have no intuition**

*Q: I'm cramming for stats. My homework answers are correct, but if you change one number I have no idea which way the result goes. Would Claude help, or is it a time sink?*

That is the situation where asking Claude on Claude.ai for an interactive visual fits well. Computing a formula and having a feel for it are different skills, and the feel comes from handling: moving a value and watching what changes. Regression and probability are good candidates, as is any topic where you can calculate the answer but can't predict how it will move. It is quick enough to do mid-study. Describe the gap, let Claude build something to manipulate, and move on once it clicks.